# Concluding early and concluding late in math-proof's siege skill

In `/math-proof:siege`, the multi-agent skill of the math-proof plugin for Claude Code, a judge ends the rounds by concluding on the goal, the ledger claim tagged [GOAL]. The conditions differ on either side of the setting MIN_ROUNDS. A verify query is a worker task that checks a written proof, and its certification is recorded as an [AUDIT] line.

| | Before round MIN_ROUNDS | From round MIN_ROUNDS on |
|---|---|---|
| Condition | The ledger holds the goal as a PROVED or REFUTED [GOAL] line, plus at least two PROVED [AUDIT] lines | The material in hand fully establishes the [GOAL] claim |
| Proof with fewer than two certifications | The ledger does not qualify, so the judge composes a wave of queries | One audit wave runs first, then the judge concludes |
| Choice once established | Conclude, or raise the goal and compose a wave for it | Conclude or raise, never both in one step |

An early qualification forces a decision in that same step. The judge is told not to run extra waves just to reach MIN_ROUNDS or to polish the result, since the proof-writing steps that follow handle polishing.

The later rule adds a bookkeeping requirement. When a complete written proof is in hand but not yet certified twice, the step that composes its verify queries must already enter the goal as settled, in the form "PROVED: [GOAL] …" or "REFUTED: [GOAL] …", with nothing placed between the status word and the tag.

Raising the goal means replacing a proved goal with a more significant statement. A raise need not wait for the audits. The step that raises writes no DONE file, because a raised goal is settled by a wave of queries and not by concluding.